Before recommending a new tool to his newsroom's production staff, Tomás wants a plain inventory. What jobs can an AI assistant actually take on in their team chat, beyond a general promise of being helpful?

The marketplace listing for the Slack plugin, which connects Claude Cowork to a Slack workspace through the official Slack MCP server, names its key capabilities. They include generating channel summaries and digests, surfacing discussions, drafting announcements and standups, and composing and editing messages to be sent to Slack.

Tomás can match these to his colleagues' needs. An editor back from leave could request a channel summary. A producer looking for an earlier conversation could have that discussion surfaced. A desk head could get a draft announcement, and anyone could have a message composed or edited before it is sent to Slack.